Want to point a teammate at the exact event where an agent run went wrong? In the Claude Managed Agents beta, a link ending in `?event={event_id}` opens that one event. Your teammate can also review the session's threads, cost, transcript and per-tool stats there, with nothing to script. All of this is in the Console session viewer.